The `instructions` field of the `server/discover` result is how a Model Context Protocol (MCP) server delivers its server instructions, according to SEP-2640 (Skills Extension, created 2026-04-23, Final status). That field is practically bounded in size. Complex workflows do not fit the model, and the proposal cited the 875-line mcpGraph skill as an example. The limit was one of its motivations for serving Agent Skills over MCP as resources.